The final quiz of AI Fluency for Builders, a Claude Academy course, consists of 8 questions. Claude Academy lists it with a duration of 6 minutes. Those 8 questions return to material from the course, including the 4D Framework and how to evaluate what AI produces, and a learner needs a score of 80% or higher on them to pass.